`calculateEngagementScore` is the webinar engagement example in the usage-reporting guide of the partner-built Zoom plugin for Claude. Registrations are participants plus absentees, and attendance rate is attendees over registrations. Q&A and poll participation are unique emails over attendees. All three rates are percentages with one decimal place, returned alongside total questions and average attendance duration.

```javascript
function calculateEngagementScore(report) {
  const { participants, absentees, qa, polls } = report;
  
  const registeredCount = participants.length + absentees.length;
  const attendedCount = participants.length;
  const participatedInQA = new Set(qa.map(q => q.email)).size;
  const participatedInPolls = new Set(polls.flatMap(p => p.email)).size;
  
  return {
    attendanceRate: (attendedCount / registeredCount * 100).toFixed(1),
    qaParticipation: (participatedInQA / attendedCount * 100).toFixed(1),
    pollParticipation: (participatedInPolls / attendedCount * 100).toFixed(1),
    totalQuestions: qa.length,
    averageAttendanceDuration: average(participants.map(p => p.duration))
  };
}
```